`match response.stop_reason:` gives Python code one place to route Claude Messages API responses. Five values get their own handlers, and `case _:` takes `end_turn` along with every unlisted value, treating each as a complete response. That default is why applications with structured outputs or strict tools should add a case for `schema_enforcement_failed`, which models later than Claude 5.5 can return on a schema mismatch.

```python
def handle_response(response):
    match response.stop_reason:
        case "tool_use":
            return handle_tool_use(response)
        case "max_tokens":
            return handle_truncation(response)
        case "model_context_window_exceeded":
            return handle_context_limit(response)
        case "pause_turn":
            return handle_pause(response)
        case "refusal":
            return handle_refusal(response)
        case _:
            return next(
                (block.text for block in response.content if block.type == "text"),
                "",
            )
```